For someone who wants finished Sigma dashboards and data apps produced out of a conversation, the Claude marketplace lists a plugin for that purpose. According to the listing, it builds both kinds of output while connected to the user's Sigma organization. The plugin is called Sigma, its maker is Sigma Computing, and the marketplace marks it as "Anthropic verified".